`Send` and `sendVideoFrame` are the methods that push custom media out of virtual devices in the Zoom Video SDK for Linux. `Send` belongs to the `IZoomVideoSDKAudioSender` stored by a virtual mic and takes the data, its length and a sample rate. `sendVideoFrame` belongs to the `IZoomVideoSDKVideoSender` stored by a virtual video source. Both are called from the start-send callbacks: `onMicStartSend` for the mic and `onStartSend` for the video source.

```cpp
// audio
audio_sender_->Send(data, len, sampleRate);

// video
video_sender_->sendVideoFrame(y, u, v, w, h, 0, rotation);
```